**A Workspace update that may be only partly applied**

An update to a Workspace on the Claude API can fail on one setting because a different request changed the Workspace, and some of the update's other changes may still be in place. Two parts of the error explain the outcome: `field` names the setting that was left untouched, and `message` tells which of the remaining changes took hold. The next step is to read the Workspace and repeat the request if the change is still desired. The beta Update Workspace endpoint labels this HTTP 409 case `workspace_changed_concurrently`.